**Q: A colleague told me Zoom's `webinar:master` reaches polls, surveys, live streams and even branding. Is it really that broad?**

Your colleague is right. The classic OAuth scopes reference in the Zoom plugin for Claude (anthropics/knowledge-work-plugins) describes `webinar:master` as "View and manage sub account's user webinars" and lists APIs in all four areas:

- **Polls:** create, get, list, update and delete.
- **Surveys:** get, update and delete.
- **Live streaming:** Get live stream details, Update a live stream and Update live stream status.
- **Branding:** Get webinar's session branding; create, update and delete a name tag; upload and delete a wallpaper; upload and delete virtual backgrounds; and Set webinar's default branding virtual background.

List past webinar poll results is not in this scope's list; it appears under `webinar:read` and `webinar:read:admin`.